Zero reported thinking-block drops can mean the Claude conversation history is unedited, or it can mean nothing was in a position to report them. Drops of earlier thinking are visible in the response's `input_transformations`, and a response has that field only when a particular beta was active. Before treating quiet responses as evidence, confirm that the request actually delivered the beta name `thinking-binding-controls-2026-08-01`.